A craft brewery asks its batch-tracking agent to total the week's fermentation readings with a short script. The agent answers that it will run the numbers, and then nothing else happens. No error appears anywhere.

The brewery runs self-hosted Claude Managed Agents, where a stalled session has two documented causes. The first is a missing worker. A worker is the process that runs tools such as `bash`, and one has to be polling the session's environment. When none is, Claude goes on replying, but the session waits without an error at the first call that needs a worker. Once a worker runs that call, the session continues.

The second cause is that the session's memory stores failed to mount. The brewery's developer should confirm that a worker is polling the right environment, and also check the memory store mounts if the session uses any.